Someone who wants to build a document template, send it out to be signed and then check where the submission stands can do all three steps through Claude. The Claude marketplace lists a plugin for this kind of signing, sending and document management, and its name is DocuSeal. Template creation, sending for signature and submission status tracking are the capabilities its marketplace entry names.